Fast mode for Opus 4.8 in Claude Code was deprecated on October 30, 2026, and removed on November 30, 2026. Fast mode is the higher-speed, higher-cost configuration, and the API rejects requests from a session that still has it on with Opus 4.8. There are two ways out. To keep fast mode, switch to Opus 5.5, which requires Claude Code v2.1.280 or later:

```
/model claude-opus-5-5
```

To remain on Opus 4.8 at standard speed, run:

```
/fast off
```